A new organization on the Claude API will not see `"service_tier": "priority"` in the `usage` object of its Messages API responses, and no request parameter changes that. Being served ahead of other traffic depends on a capacity contract that the organization must already have, and such contracts are off the market. The contract is called a Priority Tier commitment. The Messages API still supports the legacy service tiers feature, and current holders keep using it until their contracts end.